A help desk agent gets a puzzled ticket from a paralegal: Claude Desktop will read a web page when she gives it the address, yet it will not go out and find pages on a topic. She suspects something is broken.

Two separate Claude for Government settings explain it. **Web fetch** lets Claude fetch web pages and is on by default. **Web search** lets Claude search the web and is off by default. Both apply to Claude Desktop and Claude Code, so an agency that has left the defaults alone sees exactly the behavior in the ticket. A tenant administrator or organization owner finds both under **Integrations** on the admin portal's **Config** page, and can turn **Web search** on or **Web fetch** off. The related setting to review alongside **Web fetch** is **Allowed network hosts**.